A full-price charge at upgrade time, paired with a renewal date a few days more than a month away, is the expected result for someone whose Claude subscription was purchased through Google Play. Nothing is forfeited: what was left of the old plan turns into additional days on the new one, for example Claude Max, in place of a reduced bill.